To learn which credential source and workspace prevailed in the Claude Platform `ant` CLI, read the printed rows and disregard the exit code. The rows that carry the label `(active)` are the ones that won. Branching on the exit status in a script is a mistake, since the command only describes the current state and performs no health check. The command in question is `ant auth status`.